**Development Partner Program: what it is**

The Development Partner Program is an optional program run by Anthropic. An eligible organization that joins it voluntarily shares its Claude Code sessions with Anthropic and permits Anthropic to use those sessions to improve its services, which includes training models. Taking part is the organization's own choice. Not every account can enroll: accounts on Anthropic's zero data retention agreement are not eligible for the Development Partner Program.